A wedding-venue chain drafts its client proposals with Claude Sonnet 5.6 on Microsoft Foundry, using the Hosted on Azure option. For large multi-day events, the lead developer wants Claude Opus 5.6 as well, and she plans to copy the Sonnet setup and change only the model.

That copy won't carry over, because hosting options on Foundry depend on the model. Claude Sonnet 5.6 offers both choices, Hosted on Anthropic and Hosted on Azure. Claude Opus 5.6 is available only as Hosted on Anthropic.

She has two workable layouts. One keeps Sonnet 5.6 Hosted on Azure and adds Opus 5.6 as Hosted on Anthropic. The other puts both models on Hosted on Anthropic, the one option that they share on Foundry. An Opus 5.6 setup that is Hosted on Azure is not among the choices.